`appendOfflineAccess` is a boolean in the `inferenceIdpOidc` object of Claude Desktop on 3P (since version 2.7032.0), and it defaults to true. In access-token mode, meaning `bearerTokenType` is `access_token`, it adds `offline_access` to the scopes so that the identity provider returns a refresh token for silent refresh. There is one reason to turn it off: an authorization server that rejects `offline_access` as an unknown scope. In that case the administrator also adds the server's own refresh-token scope to the space-separated `scopes` attribute.